**Finishing an interrupted web search turn in Python**

A web search request to `claude-opus-5-6` can come back unfinished when the server-side loop uses up its iterations. With the Anthropic Python SDK, the follow-up sends the original user message, then `response.content` as the assistant message, and the same web search tool. Here `response` is the result of the first `client.messages.create` call, made without the Resumable Messages beta. The condition that triggers the follow-up is the stop reason `pause_turn`.

```python
if response.stop_reason == "pause_turn":
    messages = [
        {"role": "user", "content": "Search for latest AI news"},
        {"role": "assistant", "content": response.content},
    ]
    continuation = client.messages.create(
        model="claude-opus-5-6",
        max_tokens=4096,
        messages=messages,
        tools=[{"type": "web_search_20250305", "name": "web_search"}],
    )
```